**Blocking a call without touching the tool's code**

*I'd rather not edit my tool functions. Can the code iterating over Claude's tool runner refuse a call?*

In some SDKs, yes, through a take-over. Examine the tool call in the message the runner (beta) yields, then send the assistant message and a `tool_result` for every call yourself. Limit the number of turns. In TypeScript:

```typescript
runner.pushMessages(
  { role: "assistant", content: message.content },
  { role: "user", content: toolResults }
)
```

Pushing only the assistant turn there leaves the tools running. In Python and C# the function still runs after a take-over, and Go has no take-over at all, so those three must gate inside the function and return a "user declined" result. For human approval, the manual loop is the recommended design.